The limits of 100 pages and 20MB began appearing in Claude Code's PDF and request size error messages in one release of Anthropic's coding tool. With that release, Bedrock, Vertex and Foundry users stopped seeing Anthropic API pricing in the model selector, since it was misleading for third-party providers, and exiting a session began to display a hint on continuing the conversation later. All three changes belong to Claude Code 2.1.31.